`LIMITED DATA` is a flag that the law-student plugin's `cold-start-interview` skill, in Anthropic's claude-for-legal repository, adds to the practice profile, the configuration file that the interview writes about the student. The flag is added if fewer than 10 materials were shared. The skill's materials intake, which collects items such as past outlines and old exams, has a target of 10 to 20 items.